Lucía, a data analyst at a furniture retailer, wrote a short Python job to total Claude API spending. It crashes on the addition line, complaining that a number and a piece of text cannot be added together.

The job reads the Cost API (`cost_report`) of Anthropic's Admin API, where the `amount` field of a result may be a string. The Claude Cookbook's example handles this by checking the type, converting with `float(amount)` before summing, and falling back to 0 if the conversion fails:

```python
bucket_cost = 0
for result in bucket["results"]:
    amount = result.get("amount", 0)
    if isinstance(amount, str):
        try:
            amount = float(amount)
        except (ValueError, TypeError):
            amount = 0
    bucket_cost += amount
```

Here `bucket` is one day's entry from the response's `data` list. A missing `amount` also counts as 0 through the `get` default. The sum is in minor units, so Lucía divides it by 100 to show US dollars.